`users:read.email` is a Slack scope that lets the Claude app for Claude Tag read a member's profile email. Claude uses the address for checks such as the email domain when a member connects their Claude account. The scope does not connect accounts. Each member still has to run the Connect step in Slack to link their Claude account.